# Cloud sessions in Claude Code

A cloud session moves the execution side of Claude Code off your computer. In the default arrangement, its shell commands and file edits happen in an isolated virtual machine that Anthropic manages. Two proxies surround that machine. The first is a network proxy that enforces a default allowlist. The second keeps your GitHub token outside the sandbox and issues scoped credentials that the session uses inside the sandbox to access the repository.

That description applies to the default only. An organization can route sessions to a self-hosted environment, meaning infrastructure that the organization provisions itself. For those sessions, responsibility for isolation, egress control, and git credentials falls on the organization's deployment.

Cloud sessions suit two situations in particular. In the first, a developer wants commands to execute in a VM but has no wish to provision one. In the second, a person delegates tasks from a device that has no local development environment.

There are two requirements:

- **A Claude subscription.**
- **A connected GitHub account**, for work in a GitHub repository.

The GitHub requirement has an exception. When you start the session from the CLI with the `--cloud` flag and Claude Code bundles and uploads your local repository, no GitHub account is needed.

As with every isolation approach for Claude Code, a session that can reach the network can leak data that Claude can read, and prompts and the files Claude reads are still transmitted to the model.